Stripe's developer infrastructure team enabled six different AI coding assistants instead of choosing a single winner, according to Anthropic's customer case study about Claude Code at Stripe. Its reasoning was that different engineering personas gravitate toward different interaction models: infrastructure engineers prefer command-line tools, and product engineers want in-editor experiences. Team lead Scott MacVicar said at the time, "We're really just going broad and haven't started doing any consolidation."